# Troubleshooting Claude Security access and finding status

These entries cover Claude Security, the beta capability in Claude.ai that finds vulnerabilities in code and suggests patches. A Project is the group of repositories it scans.

**A teammate cannot use Claude Security.**
Check three conditions. The organization must have an active Claude Enterprise account. An admin must have enabled the feature at claude.ai/admin-settings/claude-security. The teammate's own seat must include Claude Code, which is required for each person who uses the feature.

**A user cannot create a Project, or a security lead cannot see every Project.**
Admins control both. By configuring capabilities in custom roles, they choose which RBAC (role-based access control) roles may create Projects and who may view, triage, or manage all Projects. Ask an admin to review the role.

**A GitHub Enterprise Server (GHES) repository cannot be scanned.**
Two requirements apply. The Claude GitHub App has to be installed on the GHES instance, and that instance has to be connected to Claude Code in the cloud already.

**The code is on GitLab, BitBucket, or another Git provider.**
Supply the repository's address and an auth token. Create the token for the repositories you plan to add.

**A finding changed to fixed, and nobody marked it.**
This is expected. Claude checks open findings against code that changed and marks them fixed once the fix lands.

**A fixed finding is open again.**
Claude found the issue again, which reopens the finding automatically. Click "Fix" on it to open Claude Code for that specific vulnerability.